Narrowed validation, a forced replacement or a different request sent at apply remains a blocking finding in the Anthropic Terraform provider even when the pull request includes a state migration, because migrating state does not help with them. What the migration excuses is limited to the type or attribute being migrated plus the accompanying edit to user configuration. Everything else in the pull request falls outside it. This boundary is set in REVIEW.md of anthropics/terraform-provider-anthropic for the allowed case called "A break that comes with a state migration".